**A string MCP clients carry but never read**

One MCP server might serialize its context as base64-encoded JSON, another as an encrypted JWT and a third as binary, and the 2026-07-28 specification allows all of these. A client therefore has no format to rely on, and it is prohibited from looking inside the value, parsing it, changing it or assuming anything about it. This server-only string is `requestState`, an optional field of the `InputRequiredResult` that a server returns in Multi Round-Trip Requests (MRTR) when it needs additional input.